**I'm new to the Compliance API and writing my first parser. What does a Security posture record from the Activity Feed look like?**

An Activity Feed response has a `data` array, and every element in it is one activity. A Security posture activity has the type `org_security_control_attestation_updated` and includes `id`, `type`, `created_at`, `organization_id`, `organization_uuid`, `actor`, `control`, `action` and `status`:

```json
{
  "id": "activity_01Hq7ZtYc4Vb2NmKx8RsPd3W",
  "type": "org_security_control_attestation_updated",
  "created_at": "2026-10-20T15:04:00.220114Z",
  "organization_id": "org_01JuY4bkwkH1x4PodBJaWmh2",
  "organization_uuid": "91012d09-e48b-438e-a489-1bebfd8fa6f9",
  "actor": {
    "type": "user_actor",
    "email_address": "priya@example.com",
    "user_id": "user_01WxYzAbCdEfGhJkMnPqRsTu",
    "ip_address": "192.0.2.34",
    "user_agent": "Mozilla/5.0..."
  },
  "control": "directory_sync_enabled",
  "action": "attested",
  "status": "accepted_risk"
}
```

Note that `actor` is a nested object, while `control`, `action` and `status` sit at the top level. More fields and values exist than this one example shows, so don't treat it as the complete list.